A client assertion is a short-lived JSON Web Token (JWT), issued by the developer's identity provider, that a Sign in with Claude app can use to authenticate to `auth.claude.com`. Its `aud` claim must be the **Expected audience** shown on the app's **Client authentication** tab. The JWT goes in the `client_assertion` field, and `client_assertion_type` is set to the value of this Python constant:

```python
JWT_BEARER = "urn:ietf:params:oauth:client-assertion-type:jwt-bearer"
```

Sign in with Claude is a beta feature of Claude Platform, so these parameters can change.